**`remoteFileDownloads` alone in an MDM profile**

`remoteFileDownloads`, the Claude Desktop on 3P key for SSH and WSL file downloads in Code, marks the device as managed when it is the only key in an MDM profile. WSL sessions then need `disableWslSessions` set to `false` machine-wide. Shell commands can also lose network access until the user lists hosts in Setup. Adding `allowedEgressHosts` to that profile would replace the user's configuration.